# Dreams and their cancellation in the Claude API

A dream is an asynchronous job in the Claude API's Dreams API. It takes a memory store and past sessions as its reading material and produces a reorganized version of that memory store. The API represents each dream as a `BetaDream` object.

Where the reorganized memory ends up depends on the dream's `output_behavior`. The default sends the result to a new memory store and leaves the input memory store as it was. Setting `output_behavior` to `update_existing` changes the destination, and the dream then writes its result into the input memory store itself.

Since the job is asynchronous, it can still be waiting or working when its owner decides that it is no longer wanted. The API has an endpoint for that case:

```
POST /v1/dreams/{dream_id}/cancel
```

This request stops a dream in either of two states, `pending` or `running`. In the ordinary case the returned object has `status` set to `canceled`. The exception is a dream that arrived at `completed` or `failed` first, and for that dream the response does not show `canceled`. A caller therefore learns the outcome by reading `status`, and should not infer it from the fact that the request was sent.

The Dreams API is in research preview. Its request and response shapes are volatile, and they may change without the deprecation period that stable endpoints receive. Code that cancels dreams or parses `BetaDream` objects may need revision when those shapes move.